A chief information officer preparing a board update wants to say how common it is for companies to let AI carry work through several stages, and how rare it still is for that work to cross departments. The 2026 State of AI Agents Report supplies both numbers. Anthropic and the research firm Material surveyed over 500 technical leaders, and Anthropic published the findings on December 9, 2025. More than half of organizations, 57%, deployed AI agents for multi-stage workflows. A smaller share, 16%, ran cross-functional processes across multiple teams. The officer can therefore tell the board that multi-stage use was a majority practice among those surveyed, while processes spanning several teams remained a minority one.